**Claude LTI Developer Key: how to start creating it**

The Claude LTI Developer Key is the first item created when connecting Claude for Education to the Canvas Learning Management System. To begin, sign in to Canvas as an administrator and navigate to **Admin -> Developer Keys**. Click "+ Developer Key" and then click "+ LTI Key." The key's details, such as its name and Claude's URLs, are entered next.